Modernizing the software that a public service runs on is one task that Anthropic says a public sector team can take on, and working directly with files on the desktop is another. Anthropic named both uses on July 7, 2026, when it announced the public beta of Claude Code and Claude Cowork within Claude for Government Desktop.